The Socialinsider plugin for Claude retrieves three kinds of social media data: engagement, reach and follower data. According to its Claude marketplace listing, the figures are live, and they are pulled from the user's Socialinsider account. Socialinsider's analytics cover Instagram, Facebook, TikTok, YouTube, LinkedIn and X, and the retrieved numbers are what Claude then analyzes for the user.